A developer for a real-estate listing writer builds a weekly summary of Anthropic's requests to investigate messages. The job reads JSON files from the company's bucket, and the "why it closed" column is empty for several rows. Her workaround is to guess from upload timestamps.

On Claude Platform there is a direct way to fill the column. These requests are Safety Cases, part of Enterprise Frontier Safeguards, which is in beta. The file in the Case bucket can show `status.type` as `closed` with `status.reason` set to `null`, and that can occur even when Anthropic has the team's response. The Safety Cases API differs from the file here: it always gives a reason.

Her job can keep reading the files first. For each closed Safety Case whose file has a `null` reason, it should read that same Safety Case through the Safety Cases API and use the reason given there.